Ingrid inherited a scheduling agent whose previous author announced tool changes to Claude by hand-writing special blocks into the conversation. She would like to switch the calendar tool on and off with simple method calls, while the old code still does it in one place.

The agent runs on `BetaToolRunner`, the tool runner in the Anthropic TypeScript SDK. A tool change can be sent in two ways: with the runner's `addTools()` and `removeTools()` methods, which need `betas: ['inline-tools-2026-09-15']`, or with `tool_addition` and `tool_removal` blocks that the developer appends. For a given tool, use one approach and not both.

The rule applies per tool. Before Ingrid moves the calendar tool over to the methods, she deletes the code that appends `tool_addition` and `tool_removal` blocks for it. Afterward only these calls change it:

```ts
runner.addTools(calendarTool);
runner.removeTools(calendarTool);
```